Discernment checks for Claude Code are the evaluation steps that Anthropic suggests for each durability level of a training curriculum. At Basic, ask Claude what it assumed before you accept the diff. At Middle, which covers Skills, slash commands and MCPs, test the capability on a case it might get wrong. At Lasting, which covers CLAUDE.md, hooks and subagents, audit your configuration to see whether Claude is using it the way you expect.